**Two minutes a week, for everyone**

Two minutes a week is the saving Delba de Oliveira uses to show how a personal check scales. One developer writes the check down for their own benefit; once it applies to all changes, each member of the team gets those two minutes back. Her July 22, 2026 article on Claude Code verification loops calls the result team infrastructure rather than personal infrastructure, and places the turning point at running verification on every PR (pull request).